**Q: Short intro video for Claude Cowork?**

Claude Academy has one: a 4-minute video tutorial called "Delegating your first task in Claude Cowork". It covers the basics in three parts. The video shows how to set up folder access and connectors, how to delegate your first task, and how to review Claude's plan before Claude makes changes on your machine. It suits someone new to Claude Cowork, the product that lets you hand off complete tasks to Claude, with Claude working directly with files on your computer, your connected tools and your browser.